Marking a call attendee as a "Champion" in Common Room takes up to three tools. `commonroom_list_objects` with objectType `Tag` finds tags that already exist so they can be reused; `commonroom_create_object` with objectType `Tag` and entityType `contact` makes one that is missing; `commonroom_update_object` attaches it. The organization, meanwhile, receives one note covering the call's summary, its objections, and next steps with owners and dates. Role tags and this note are proposed, in addition to attendee activities, by call-prep in the Common Room plugin.